A consultant who helps companies adopt software is writing a one-page guide on letting a vendor's AI product charge usage to the company's own Anthropic account. She wants a short list of who should decline the offer.

Anthropic names three groups for linked billing, the beta feature that lets products built on the Claude API bill a customer's usage to that customer's Claude Platform organization. Customers who need HIPAA coverage, FERPA coverage, or customer-managed key coverage shouldn't link their organization to a product.

A related detail belongs in her guide: linked requests run in the product's organization, so the product's data retention and encryption keys apply, and the customer's own arrangements don't. Her guide can ask one question first, whether the company needs any of those three kinds of coverage, and advise against linking when the answer is yes.